Moving his team's Claude automation to their Google Cloud account, an infrastructure administrator assumes he must generate a long-lived cloud key and save it in the repository so the workflow can sign in. That step isn't how the Claude Code GitHub Action connects to a cloud provider.

When the action routes inference through Amazon Bedrock (`use_bedrock: "true"`), Google Cloud's Agent Platform (`use_vertex: "true"`), or Microsoft Foundry (`use_foundry: "true"`), it authenticates through OIDC identity federation instead of a Claude API key. As a result, no static cloud credentials are stored in the repository, and this holds for all three providers.

He sets `use_vertex: "true"` on the `anthropics/claude-code-action` step, completes the provider's federation setup, and leaves out `anthropic_api_key`, which isn't needed for Bedrock, Agent Platform, or Foundry.